**An instruction added right after Claude's reply**

An application learns of a mode change just as Claude finishes answering, and it has a new operator instruction ready to append. With Claude's turn last in the conversation, that position is too early. The application waits for the next user message, whether typed text or tool results, and puts the instruction behind it. This follows the placement rules for `role: "system"` messages, which the Claude API enforces by returning a 400 error.